Zero data retention does not extend to the desktop apps that users create by installing a Claude artifact on Mac or Windows. The limit is stated in Anthropic's changelog entry "Install Claude artifacts as apps," dated November 24, 2026, which says that "installed apps aren't covered by zero data retention." It concerns the beta Claude Desktop feature that appears in an artifact's menu as "Install as app."